**Q: Claude Desktop signs our people in to the cloud provider inside the app. Does Claude Code need a separate configuration for that, and which version supports it?**

Claude Code uses the same fields on the Enterprise Admin Console's **Connection** page as Claude Desktop. The version depends on the type of sign-in:

- **In-app Google sign-in:** Claude Code 2.1.340 and later.
- **In-app Workforce Identity or Entra ID sign-in:** Claude Code 2.1.345 and later, unless the sign-in flow is `broker` and you haven't allowed browser sign-in.

Set up your sign-in before developers update to the version that has it, because where Claude Code signs developers in, it refuses prompts until they run `/login`.